A webhook reporting that a credential was archived or deleted in Claude Managed Agents (beta) has two possible causes. The credential may have been archived or deleted directly, or the same operation was applied to its vault, the collection that holds it. Archiving a vault with three credentials, for instance, produces three `vault_credential.archived` events along with the vault's own event, `vault.archived`. Deletion follows the same pattern: one `vault_credential.deleted` per credential accompanies `vault.deleted`.